A developer building a recipe app for iPhone already uses Apple's Foundation Models framework to suggest meals, and now wants a hosted language model to plan a whole week of dinners. She assumes this means bolting a second, unrelated AI stack onto the app.

Claude for Foundation Models covers this case. It is a Swift package, currently in beta and published at github.com/anthropics/ClaudeForFoundationModels, that offers Claude inside the Foundation Models framework as a server-side language model, meaning one that runs remotely and not on the device. Its purpose is to bring Claude to apps on Apple platforms through the framework they already use. She adds the package, creates a `ClaudeLanguageModel`, and hands it to a `LanguageModelSession`. Her app must run on iOS 27 (beta), the iOS release whose framework supports server-side models.